A developer at a publishing house has a Python MCP tool that copies manuscript archives to storage, one after another. He wants it to tell Claude Code "still working" so that long copies aren't cut off.

The MCP Python SDK provides `report_progress` for sending these progress updates. The function must start with `async def` and take a parameter of type `Context`. The SDK fills in that value, and the name `ctx` can be changed.

```python
from mcp.server.mcpserver import Context

@mcp.tool()
async def copy_archives(ctx: Context) -> str:
    """Copy all 10 archives to storage."""
    for number in range(1, 11):
        await copy_archive(number)  # his own function
        await ctx.report_progress(number)
    return "All 10 archives are copied."
```

The number passed to `await ctx.report_progress(...)` shows how much work is done so far. An integer or a decimal works, provided it goes up every time. Each call resets Claude Code's idle timeout, the limit on how long a tool can stay silent.